Expert implementation support is one of the services included in Claude for Financial Services. It is delivered in three forms: tailored onboarding, training, and best practices. This support sits alongside the other parts of the offering, which are the financial data connections and the specialized Skills for institutional-grade analysis and frameworks.